Claude Platform on AWS handles customer-managed encryption keys (CMEK) as a separate case. CMEK means Anthropic encrypts certain data at rest with a key the customer creates and controls, and on this product the key is kept in AWS KMS. Setup requires the Admin role. The product has its own CMEK setup page, distinct from the AWS KMS page meant for Claude Platform and Claude Enterprise. An organization is on Claude Platform on AWS if its Claude Console sidebar shows **Account managed by AWS**.